An online plant nursery builds garden plans with a coordinating agent and a second agent that writes seasonal care notes. The developer tries to filter the care-note fragments out of the main stream and finds none to filter.

Nothing is being dropped. With event deltas in Claude Managed Agents (beta), a stream connection previews only the thread it is reading. The session-level stream, `GET /v1/sessions/{session_id}/events/stream`, previews the primary thread, and previews from a child thread are never cross-posted to it.

Showing the care notes as they are generated takes a second connection to the subagent's own thread stream, `GET /v1/sessions/{session_id}/threads/{thread_id}/stream`, with `event_deltas[]` set to `agent.message`. The thread can be found by listing `GET /v1/sessions/{session_id}/threads`. A connection opened after the subagent's model request has started receives no deltas for that in-flight message.